Anyone checking which tools Claude gains for building maps and location apps with live Mapbox data will find these eight names among them: `category_list_tool`, `category_search_tool`, `directions_tool`, `elevation_tool`, `ground_location_tool`, `isochrone_tool`, `map_matching_tool` and `matrix_tool`. They form part of a longer list under "Tools" on the Claude marketplace page for the Mapbox connector.